An antiques dealer's auction watcher keeps one tab per lot. The developer, working with `claude-mythos-5-2`, wonders whether tab names must follow a required pattern, and meanwhile recycles "lot-view" for whichever page opens next.

No pattern is imposed. In the Claude API's browser use tool (`browser_toolset_20260801`), the application assigns each `tab_id`, the string by which Claude addresses a tab. Any stable, non-empty value works within the limits of 4,096 characters and no control characters or Unicode line or paragraph separators. The page identifier from the automation library is a good candidate, and so is a home-grown counter producing `tab-1`, `tab-2`, and onward.

Recycling is the part to fix. While an earlier result's `browser_state` block, the application's tab report, still shows a tab with a given identifier as open, that identifier must not be handed to another tab. A counter that only increases avoids the clash.